Devon manages laptops at a design agency. He added custom rules for Claude's safety review to the configuration he deploys to devices, and they work on one group of machines but have no effect on another. The second group gets its Claude Desktop on 3P configuration from the Enterprise Admin Console.

The key involved is `autoModeRules`. It tells the Auto mode safety classifier, which reviews Claude's actions and blocks those it judges risky, what the organization trusts, and it adds block and allow rules. It is set wherever devices get their configuration. A device on the Enterprise Admin Console's configuration ignores the key from the other sources.

For the second group, Devon must set `autoModeRules` in the admin console. The first group can keep getting it from the place that already supplies its configuration.